The `authorization_token` value in a Messages API request comes from you. With the MCP connector (beta), which connects Claude to remote Model Context Protocol (MCP) servers, an OAuth server needs an access token that your code obtains, refreshes and places in the server entry:

```json
{
  "type": "url",
  "url": "https://mcp.example.com/sse",
  "name": "example-mcp",
  "authorization_token": "YOUR_TOKEN"
}
```

Claude Managed Agents takes credentials another way. Each session references a vault, so the agent definition holds no secrets.